Organization Wallets is a TRES Finance report with API type `INTERNAL_ACCOUNTS`, in the Reference Reports category. The tres-report-advisor catalog in the TRES Finance plugin for Claude Code describes it as the single source of truth for the wallet inventory and notes that it also shows when each wallet was added to TRES. It has one raw_data tab with 11 columns, including Wallet Name, Wallet Address, Platform(s), Status, Type, Total Fiat Value ($), Added Date, Tags and Is Active.